Enterprise Frontier Safeguards (EFS) access changes what data-retaining workspaces may hold. After an organization on Claude Platform on AWS gets the beta, any workspace configured to retain data, whether in Anthropic-managed storage or your own bucket, may keep copies of API requests and responses. Those copies remain even if you reconfigure workspace or organization settings later. Your team can read one in just two cases: you connected **Safety Case and Transcript storage**, or Anthropic flagged the copy for your review.